History or stream? For one subagent's thread in a multiagent Claude Managed Agents (beta) session, that choice determines the endpoint. Past events, delivered page by page, come from `GET /v1/sessions/{session_id}/threads/{thread_id}/events`, named ListThreadEvents and called in Python or TypeScript as `client.beta.sessions.threads.events.list`. An SSE stream of the same thread comes from `GET /v1/sessions/{session_id}/threads/{thread_id}/stream`, named StreamThreadEvents and called as `client.beta.sessions.threads.events.stream`.